**Will one rewritten conversation error out in my overnight batch?**

*Live Claude Opus 5.6 calls give me a 400 when history was edited before a thinking block. I expect the same in the Message Batches API.*

The default differs there. With `thinking.block_binding.prefix_mismatch_behavior` unset, the Message Batches API doesn't fail an item over the history-editing check. It drops the failing thinking blocks or, on some models, can let them through.

An item comes back as `errored` for a history mismatch only if you set `prefix_mismatch_behavior: "error"` explicitly, and that field requires the beta `thinking-binding-controls-2026-08-01`. A batch with no errored items therefore doesn't prove your history was unedited unless `"error"` was set.